**When a region picker blocks Claude sign-up**

If users must pick a region or type a server URL in Claude before a connector connects, that connector doesn't meet the prerequisites for sign-up with Claude, a beta feature, since no such form is allowed. Removing the form isn't enough by itself. The connector must also be remote, and its listing must show the value **Always required** for the setting named **Authentication requirement**.